Users of a cooking app photograph handwritten recipe cards on new phones, and the developer wonders whether every large photo will bounce. Most will not: the Claude API shrinks an oversized image to fit the model's limits by default. That leniency ends at the API's request limits, such as 8,000 px on the longest side and a stricter per-image limit on many-image requests. Past those, the request fails with a validation error.

If the app later highlights ingredients by position, silent shrinking matters. An image block in a Messages request can opt into rejection:

```json
{
  "type": "image",
  "source": { "type": "base64", "media_type": "image/png", "data": "..." },
  "transformations": { "oversized_image": "error" }
}
```

A marked image that would be resized produces a 400 `invalid_request_error`. Omitting the field means `"downsize"`. Screenshots and zoom images returned in a `tool_result` to the computer use or browser use toolsets are a separate exception: oversized ones are rejected.